**Can Claude Tag watch CI on a PR that I opened myself? I'd rather not get pinged for every green run.**

Yes. Claude Tag, the @Claude in your team channel, can follow a pull request no matter who opened it, so yours qualifies just as one of Claude's own does. While following it, Claude posts each CI result (the outcome of the automated checks) in the thread. To keep the notifications down, ask it to tag you only when a check fails. A request could read: "Follow this pull request, post each CI result here, and tag me only if a check fails."